Most diamonds wins, fewest tokens breaks a tie, and just the best single run is scored. Competitors under these rules do not steer the Minecraft bot themselves: they choose a model, write a system prompt and attach skills and MCP tools, and then Anthropic's cloud runs the resulting agent and controls the local bot over MCP. These are the rules of Agent Battle, Anthropic's hands-on workshop on Claude Managed Agents.